Each time a translation agency's agent reports on a long catalog job, its code pastes in the whole job log from the first line. The conversation fills with repeated lines, and nothing in the text says whether the job has finished.

The agent uses async tools on the Claude Messages API, in which a slow call stays open through `tool_result` blocks that have `status: "running"`. Two rules govern the `content` of such a progress update. It should say that the work is still running. Apart from the job ID, it should hold only output that the application hasn't sent to Claude yet. Tracking what has already gone out is the application's task.

```json
{
  "type": "tool_result",
  "tool_use_id": "toolu_07",
  "content": "Job 45 is still running. Newly finished: chapters 4 and 5.",
  "status": "running"
}
```